A Claude Skill stores an approach to a task so that Claude follows it without a fresh explanation. The right candidate is a task the user has already explained to Claude more than once. There is a concrete cue to watch for: when the same three things (format, tone and example) have been named for the same task twice, it is time to package them into a skill.